**Disabled built-in tools**, in the in-app configuration window of Claude Desktop on third-party (3P), gives the `WebSearch` row and the `WebFetch` row a menu with three choices: **Everywhere**, **Claude only** and **Code only**. The choice sets where the tool is removed, so no JSON has to be written. Where the resulting `disabledBuiltinTools` list needs a plain name, the window adds the placeholder `mcp__none__none`, which matches no tool. Removal from one part of the app requires Claude Desktop 19.9903.0 or later; earlier versions leave the tool on.